**Token counts show up, but the breakdown is blank**

*We've been comparing models by sending OpenAI SDK requests to the Claude API. Our dashboard shows totals fine, yet the panels fed by the token detail objects have nothing in them. Did we misconfigure something?*

Your setup is not the cause. Claude's OpenAI SDK compatibility layer, the feature that serves those requests, fills in three usage counts: `usage.prompt_tokens`, `usage.completion_tokens` and `usage.total_tokens` are all fully supported. The two breakdown fields, `usage.prompt_tokens_details` and `usage.completion_tokens_details`, are always empty. Build the comparison dashboard on the three counts, and drop or hide the panels that depend on either details field for Claude traffic.